Whether a company's inputs and outputs feed into model training is a question Anthropic answers for its enterprise customers: by default, they are not used to train Anthropic's models. That default applies to prompts, data and results. Customers who want to examine Anthropic's data practices are pointed to the Trust Center. The statement is made on Anthropic's Claude enterprise solutions page.